Shared skills in Claude are view-only for the people who receive them. On Team and Enterprise plans, a recipient can enable a shared skill and use it but can't edit its contents. When the creator updates the skill, recipients get the new version automatically the next time they use it. The creator can remove someone's access at any time, and a person who leaves the organization loses access automatically.